Anthropic's article "How to scale agentic coding across your engineering organization" advises developers to order a prompt from the top down: state the high-level goal first, then add the implementation details. Agentic coding tools are assistants such as Claude Code that understand broader context and handle multi-step tasks. The article's example opens with "Build a REST API for user management" and then lists the specific endpoints and requirements. According to Anthropic, that arrangement works better than mixing everything together in one request.